Your scheduled job keeps its arguments when you move to a newer verifier for the beta Access Transparency log. An invocation like this one stays untouched, along with its timing:

```bash
axt-verify --org 25f6429a-3293-49bf-afed-cb312911554b \
  --state /var/lib/axt-verify/25f6429a-3293-49bf-afed-cb312911554b.state \
  run
```

Only the binary is replaced. Doing so early is safe: while the log is still writing an earlier leaf version (entry format), a newer release rebuilds that version too and verifies as before. To get the newest `axt-verify`, rerun `go install github.com/anthropics/axt-verify/cmd/axt-verify@latest`.